`"titles"` is the value of `thinking.display` that requests thinking titles, a beta feature launched on December 21, 2026, for Claude 4 and later models. A thinking title is a short status line telling users what Claude is working on while it thinks. Titles come in place of the thinking summary. The request must be a streaming request and carry the `thinking-display-titles-2026-12-01` beta header. The display setting looks like this:

```json
{ "thinking": { "display": "titles" } }
```